**Halving a date range until nothing is left**

To balance work, a mapping company's backfill splits busy time ranges in half repeatedly. Eventually a slice starts and ends at the same moment, and the request comes back as a 400:

```text
created_at.lt must be strictly after created_at.gte.
```

On the Claude Compliance API's `GET /v1/compliance/apps/sessions/local`, which lists sessions run on users' machines, the upper bound (`created_at.lt` or `created_at.lte`) must be after the lower bound (`created_at.gte` or `created_at.gt`). Equal values pass in just one pairing, `created_at.gte` with `created_at.lte`. If that pairing is reversed in time, the `invalid_request_error` reads `created_at.lte must be at or after created_at.gte.`

The backfill uses `created_at.lt`, so it should stop splitting before the two ends meet. For any refused slice, send an upper bound later than the lower one, or omit one bound.